Sessions share one process in the local-experiment worker of a self-hosted Claude Managed Agents server, and that process also holds the environment key. Any other use of your own workers should keep sessions apart. Give each session its own container, launched by a spawn script for example, and supply the work item's secret where the environment key would otherwise go. The command to run in each of those containers is `ant beta:worker run`.